An online programming course sends each student submission to Claude Fable 5.1 for feedback. The prompt template ends with "Does this program compile without errors?" Now and then an ordinary homework exercise gets no feedback, and the response carries `stop_reason: "refusal"`.

That value marks a request blocked by Claude Fable 5.1's safety classifiers. When the request is harmless, as homework is, the block is a false positive. Compile-check phrasing is one of the situations that make false positives more likely on this model, so the template's closing question is the first thing to change.

Replace it with a question about bugs:

```text
Are there any bugs in this program?
```

The rewording avoids the phrasing associated with false positives while still asking the model to look for problems in the code. False positives can still occur on Claude Fable 5.1, so the course backend should keep checking `stop_reason`.